**Where does Claude's thinking setting go in a Chat Completions call? My editor's autocomplete for the OpenAI Python SDK offers nothing like it.**

Autocomplete is right: the OpenAI SDK defines no `thinking` parameter. With Claude's OpenAI SDK compatibility layer, you send it as an extra field in the request body, which in Python means `extra_body`. This call enables a 2,000-token budget on Claude Sonnet 4.6:

```python
import os
from openai import OpenAI

client = OpenAI(
    api_key=os.environ.get("ANTHROPIC_API_KEY"),
    base_url="https://api.anthropic.com/v1/",
)

response = client.chat.completions.create(
    model="claude-sonnet-4-6",
    messages=[{"role": "user", "content": "Who are you?"}],
    extra_body={"thinking": {"type": "enabled", "budget_tokens": 2000}},
)
```

Keep `budget_tokens` at 1,024 or more and below `max_tokens` or `max_completion_tokens`, whichever you set. On Claude 5 and later models and Claude Mythos Preview, drop the field, as thinking is on by default.